**`tools` and `tool_choice`**

`tools` is the Claude API parameter that defines tools the model may use, and it covers two kinds. With client tools, the model may return `tool_use` content blocks; you run the tool with the generated input and can optionally send results back in `tool_result` blocks. Server tools, such as the web search tool, each have their own behavior. `tool_choice` governs how the tools are used: a specific tool, any available tool, the model's own decision, or no tools at all. Both are optional in beta Message Batch `params`.